**Generated system prompt for the computer use tool**

The computer use tool gives Claude screenshot, mouse and keyboard control of a desktop. Adding it to a Claude API request makes the API generate a system prompt specific to computer use. That prompt resembles the ordinary tool use system prompt, but its first lines are:

> You have access to a set of functions you can use to answer the user's question. This includes access to a sandboxed computing environment. You do NOT currently have the ability to inspect files or interact with external resources, except by invoking the below functions.

Anything you pass in `system` is kept and used to build the combined prompt.